**Our lab gets piles of study reports and instrument files that someone has to retype. I heard Benchling has something for that. What does it do, and how much time does it save?**

That feature is Data Entry Assistant, one of Benchling's assistants powered by Claude. It takes unstructured data from study reports or instrument files and turns it into structured, searchable records. Anthropic's case study on Benchling says this saves hours per study and reduces transcription errors. The headline figure it reported is up to 2 weeks saved for scientists who would otherwise spend that time transforming complex data. Note that 2 weeks is stated as an upper bound.